**My Postgres password file is readable from Claude Code's sandbox. How do I hide it from the commands Claude runs?**

List it under `sandbox.filesystem.denyRead` in a Claude Code settings file. That key blocks sandboxed commands from reading the paths you name, and it is meant for cases like yours: credential files that the sandbox's default read policy would otherwise leave exposed.

```json
{
  "sandbox": {
    "filesystem": {
      "denyRead": ["~/.pgpass"]
    }
  }
}
```

Check one thing first. If a sandboxed tool still has to authenticate with that credential, a plain read block is the wrong tool. To protect a credential file while it remains usable through the sandbox proxy, use Claude Code's `sandbox.credentials` setting instead of `denyRead`.